**`MuteAudio` and `UnMuteAudio` as the Zoom plugin uses them**

`MuteAudio` and `UnMuteAudio` are methods of the Zoom Windows Meeting SDK's `IMeetingAudioController`. The partner-built Zoom plugin's guide mutes the local user with `MuteAudio(0, true)`, saying the user ID can be 0 or one's own ID, and unmutes with `UnMuteAudio(0)`. For all participants it calls `MuteAudio(0, false)`, which the guide describes as host only, with userId 0 standing for everyone and `false` preventing participants from unmuting themselves.

```cpp
audioCtrl->MuteAudio(0, true);   // mute self
audioCtrl->UnMuteAudio(0);       // unmute self
audioCtrl->MuteAudio(0, false);  // false = don't allow self-unmute
```